The product-legal `cold-start-interview` skill, from Anthropic's anthropics/claude-for-legal repository, tells non-lawyer users that the plugin will pause before steps that have legal consequences. It names three such steps: clearing a launch, publishing a marketing claim and approving a claim for external use. At each pause the plugin will ask whether the user has reviewed the matter with an attorney, and it will put together a short brief so that the conversation with the attorney is fast.